What if `anthropic.MessageNewParams` has no field for something that has to go in the request body? The Anthropic Go SDK lets a call such as `client.Messages.New()` carry the extra data through a request option. You describe the location with a path in sjson syntax, supply the value as the second argument, and pass both to `option.WithJSONSet`. Here `params` holds the ordinary typed fields:

```go
client.Messages.New(context.TODO(), params,
	option.WithJSONSet("some.json.path", map[string]string{"my": "object"}),
)
```